Upgrade day is on the calendar for an auction house's lot-description agent. The checklist says to extract the new release and start it, with no mention of the extra variable name and the key-file mount that were added by hand last spring.

That gap matters for self-hosted Claude Managed Agents on Docker Compose, because an upgrade replaces `docker-compose.yml`. Whatever was edited into the old copy is absent from the new one. Two kinds of edit are affected:

- variable names added to the `environment:` list of the `cma-server` service, which is the only set of variables the server container receives
- lines added to the `x-server-mounts` list for credential files, such as `- ./gcp-key.json:/etc/cma-server/gcp-key.json:ro`

The checklist needs one more step, placed before the start command: repeat those edits in the new release's `docker-compose.yml`, and only then bring up its stack.